**Blocking Code Mode with an existing MDM policy or managed settings file**

An existing MDM policy or managed settings file is where the Code Mode block goes when your organization already deploys one. Code Mode is Claude Code's experimental feature for making tool calls from JavaScript. Add `CLAUDE_CODE_EXPERIMENTAL_CODE_MODE` with the value `0` to that policy's `env` block, and also to any server-managed settings that already deliver a policy. Be careful with a new higher-ranked source, such as server-managed settings that you weren't using before. If the variable goes there, Claude Code by default ignores your existing policy's permission rules and most of its other settings.